**Programmatic tool calling with async tools**

Programmatic tool calling lets Claude's code make tool calls, and on the Claude Messages API those calls can't be async. Such a call appears as a `tool_use` block whose `caller` field names code execution. The application has to answer it with a final result, not with a running result that reports work still in progress. The message that holds this final result may also include a late result, meaning a result for a different async call that started earlier.